**Questions and answers: an HTTP 403 from a Go or Java service on Claude Models on Google Cloud (Anthropic managed)**

*Who returns the 403 for a missing permission?* Google Cloud does. Its gateway at `claude.googleapis.com` checks the Google Cloud credentials, then checks that the caller holds the IAM permission the request needs. A caller without it receives HTTP 403. Forwarding to Anthropic, which validates the request, is the gateway's third step, after that check.

*Which identity is the caller?* That depends on the credential the SDK client found first. It looks for a token provider passed at creation, then a Google credentials object passed at creation, then Application Default Credentials (ADC). A provider left in the code wins over anything ADC would supply.

*What does that mean in Go?* The provider is an `oauth2.TokenSource` passed as `TokenSource`, and the client keeps the token cached until it expires. Go has no credentials object option, so without a token source the client uses ADC.

*And in Java?* `GoogleCloudBackend.fromEnv()` reads ADC together with the project, location, workspace ID, and base URL environment variables. Explicit credentials go through `.bearerTokenSupplier()` or `.googleCredentials()`.

*How can I tell whether ADC itself is working?* Run this command:

```bash
gcloud auth application-default print-access-token
```

*What is the token?* It is a Google OAuth 2.0 access token with the `https://www.googleapis.com/auth/cloud-platform` scope, sent in an `Authorization: Bearer` header on each request. Holding the IAM permission is a separate check from having working credentials.